**Keeping a huge class moving at the same pace**

A workshop facilitator facing a room of several hundred beginners could not stand over each shoulder to help people write their first request. PwC's answer, described by partner Ussama Baggili in Anthropic's customer Q&A, was to put the guidance inside the tool. To pace 400 people through an hour-long training, PwC built a coach plugin for Claude Code, which helps trainees move forward as they type their prompts. The plugin tells them what the training will take them through, which sets its structure, and walks them step by step to their first prompt. It also coaches a way of working with Claude: start with the outcome in mind, then work backwards from there.